**Keeping Claude Code on a subscription's included usage**

Subscribers who want Claude Code to consume their plan's included usage, and who want to avoid surprise API bills, need an environment with no API key defined in it. A key found there takes priority over the subscription. For the occasional task that calls for a particular key, a temporary setting is the recommended approach. The rest of the time, the environment variable to leave unset is `ANTHROPIC_API_KEY`.